Uploading is one of several file operations that a Go application can perform against the Claude Files API. An application may also want to see which files exist, look up the metadata of a particular file, download a file, or remove one it has finished with. With Claude API Go SDK 1.65.0 or newer and no beta header, those needs map in order to `client.Files.List`, `client.Files.GetMetadata`, `client.Files.Download` and `client.Files.Delete`, alongside `client.Files.Upload`.